**Sorting, tidying, or pruning reasoning blocks triggers a 400**

Helper code that rearranges an assistant message, rewrites its reasoning, or removes part of a run of thinking blocks gets a 400 error from the Claude API when the tool result is sent. A subtler slip is recognizing only one kind of reasoning block. Claude's message can hold two, and omitting the second makes the turn incomplete, with a 400 error possible. The easily missed type is `redacted_thinking`, which has to be returned next to `thinking` in the original sequence.